Before a product launch, a marketing lead needs three things other people will see: a polished one-page visual, a presentation for the sales team, and a planning document her colleagues can keep working on.

On Claude's paid plans, each need has a matching tool. Claude Design makes on-brand visuals and mockups, which suits the one-pager. Claude Slides makes presentations. Claude Docs makes living documents written with Claude and a team, which fits the plan that keeps changing.

She asks for what she wants in the conversation, for example, "Make a one-page visual summary of this launch plan." Once a result exists, she can edit it herself or tell Claude what to change. When it is ready, she can share it by link or export it.